Spend category decomposition is the method that the variance-analysis skill in Anthropic's finance plugin applies to operating expenses when price/volume is not applicable. It has six categories:

1. Headcount-driven costs: salaries, benefits, payroll taxes, recruiting.
2. Volume-driven costs: hosting, transaction fees, commissions, shipping.
3. Discretionary spend: travel, events, professional services, marketing programs.
4. Contractual/fixed costs: rent, insurance, software licenses, subscriptions.
5. One-time / non-recurring items: severance, legal settlements, write-offs, project costs.
6. Timing / phasing: spend shifted between periods vs plan.